An executive search consultant hears that a retailer has replaced its chief financial officer. She is less interested in the departing executive than in the finance directors and managers who reported upward to that person, since their situation at work is now different. How can she find them?

One of the three skills in the Lusha Talent Sourcing plugin, listed in the Claude marketplace, addresses this. It is called `leadership-change-sourcing`, and it finds people whose position changed because a senior leader above them left or was replaced. According to the plugin's listing, it is meant for when the user asks who is in play after a leadership change or asks about executive departures.

Her question matches that wording, so she could put it to Claude as, "Who is in play after the leadership change at this retailer?" The people the skill looks for are those below the leader who left.